**How to run a safe `@zoom/rivet` upgrade**

These steps follow the rivet-sdk skill of the Zoom plugin, a partner-built Claude plugin in the anthropics/knowledge-work-plugins repository on GitHub.

*Before you start, gather the version signals.* The skill names three places that show which Rivet version is in play and what has changed:

- the `@zoom/rivet` package version recorded in `package.json`;
- the TypeDoc modules, classes and type aliases published under `zoom.github.io/rivet-javascript`;
- the changelog updates at https://developers.zoom.us/changelog/.

*Then work through the skill's safe upgrade checklist.*

1. Pin both the current `@zoom/rivet` version and the target version you are moving to.
2. Compare the TypeDoc module pages, looking for constructor options and endpoints that have changed.
3. Validate the event names and payload fields that your handlers use.
4. Revalidate the OAuth install/callback flow, together with token persistence.
5. Revalidate the per-module port and the `/zoom/events` mapping.

Two of the signals feed directly into the first steps. The entry in `package.json` tells you the package version that step 1 pins as current, and the TypeDoc pages under `zoom.github.io/rivet-javascript` are the material for the comparison in step 2. Steps 3 through 5 turn to the application's own event handlers, its OAuth flow and stored tokens, and its ports and event path.